**If a dataset has to stay inside my network, can the agent still work on it, and what leaks out?**

It can, using a self-hosted sandbox in Claude Managed Agents (beta). There the sandbox's files and processes remain on your worker, the program that carries out the agent's bash and file tool calls on your machines. A cloud environment is different, since its sandbox files and state reach Anthropic.

The boundary is tool output. Whatever a tool returns to the model still reaches the Managed Agents service. A command that counts the dataset's rows returns a number, and that number is sent. A command that prints the rows returns their contents, and those are sent too. The file staying on your worker does not cover what a tool reads out of it.